**Could someone give me a cheat sheet of the outside-the-code settings for the Anthropic Java SDK? I can never remember which dotted name matches which uppercase name.**

`AnthropicOkHttpClient.fromEnv()` in the Anthropic Java SDK reads three settings, and each one has two spellings: a Java system property (the dotted name) and an environment variable (the uppercase name).

| Setting | System property | Environment variable |
| --- | --- | --- |
| API key | `anthropic.apiKey` | `ANTHROPIC_API_KEY` |
| Auth token | `anthropic.authToken` | `ANTHROPIC_AUTH_TOKEN` |
| Base URL | `anthropic.baseUrl` | `ANTHROPIC_BASE_URL` |

When both forms in a row are set, the system property takes precedence over the environment variable. For the two credentials, prefer the environment variable to a `-D` flag, since other users of the same computer might be able to read the command line. The base URL defaults to `https://api.anthropic.com` when you set neither form.